A beekeeping co-op keeps its hive inspection logs in a small Rust program with an ordinary blocking `main`, and one member wants Claude to turn each week's notes into a summary. She expects to add a single dependency and call a function.

Anthropic's Rust SDK, currently in beta, takes two dependencies. Its interface is async only, so the Tokio runtime has to be installed next to the `anthropic` crate:

```bash
cargo add anthropic
cargo add tokio --features macros,rt-multi-thread
```

Her entry point then becomes an `async fn main()` marked with `#[tokio::main]`, and each call to Claude is awaited. Two things on the machine also need checking before the first build: the Rust version must be 1.94.1 or later, and a C compiler must be present.